A retired teacher wants to chat aloud with Claude on an Android phone while watering the garden, but sees two similar small icons in the box where messages are typed and isn't sure which one to press. The feature for this is Claude's voice mode, a two-way spoken conversation, and it starts the same way on iOS and Android. First, open the Claude app on the device. In the text input field, tap the voice mode icon, which is the sound wave symbol sitting next to the microphone icon. Next, choose a voice for Claude. After that, simply start speaking and the conversation begins. Voice mode is available on all plans, including Free, and it is built to work best from a phone, so the teacher is already on the most suitable device.